**Zoom S2S tokens: minted with what, used for what?**

They are minted with `account_credentials` and used for server-side REST API calls. That is how the "Server-to-Server OAuth With Webhooks" guide describes them in the partner-built Zoom plugin for Claude, found in Anthropic's knowledge-work-plugins repository. S2S stands for Server-to-Server OAuth. In the guide's design, your backend periodically requests an S2S access token and then calls Zoom REST API endpoints to create or update resources. The guide assigns correct minting of the token to the zoom-oauth skill, and the API calls made with it to the zoom-rest-api skill. Incoming webhooks don't use this token, since they are verified through webhook secrets or signatures.